`tool_use` is the stop reason under which strict tool use makes its promises. For a Claude API tool defined with `strict: true`, a response with that stop reason meets two conditions. The `input` field of the `tool_use` block strictly follows the tool's `input_schema`. The `name` in the block is always valid, meaning it belongs to one of the tools provided in the request or to a server tool. The guarantees are stated for this stop reason, so check it before handling the call.